**We've already added repeats and written more cases, and our pass/fail eval for a Claude API assistant still can't resolve the gains we care about. Anything left to try?**

Two levers remain after more reps and more cases. You can change the metric, replacing the binary pass/fail score with a pairwise one or a continuous one. You can also trim the set to the discriminating cases, those that tell the compared variants apart, and iterate on only those. The second option carries a condition: run a confirmation on the full set at the end. The trimmed set serves iteration only and does not replace that final full-set check.